**A 50% cut in merge time**

Halving the time it takes to merge code is one of the outcomes Anthropic cites in a customer story. The result, stated as "50%: Reduction in time to merge code," belongs to Travelers, which has deployed Claude assistants and uses Claude Code in its engineering work. Anthropic reports the number in its case study titled "Deepening risk expertise through AI."